**Letting Microsoft 365 files through a firewall**

For Microsoft 365 files to pass an organization's firewall, an admin takes two steps: export the allowlist once more, then put its new entries into the firewall or proxy rules. The added entries are the hosts that supply file content to the Microsoft 365 connector, which lets Claude work in Microsoft 365. Anthropic added them in the week of December 7–11, 2026, to the firewall allowlist found in the Setup window of Claude Desktop on third-party (3P), where Claude runs through the organization's chosen provider.